**Lazy authentication (MCP connectors for Claude)**

Lazy authentication, sometimes called mixed auth, is a way to build the MCP server behind a Claude connector so that OAuth sign-in is postponed. Claude can connect to the server, list its tools, and call any tool that doesn't need the person's account as soon as the connector is added. The sign-in request comes only when Claude calls a tool that does need the account. This differs from the usual behavior of a connector that uses OAuth sign-in, which asks each person to sign in at the moment they add it.